A database restore in self-hosted Claude Managed Agents replaces the current database with a backup. Four kinds of records come back exactly as the backup held them: agents, environments, vault credentials, and sessions. Changes made to them after the backup are absent from the restored database, so you repeat those changes yourself once the old server is running. An agent that you archived after the backup, for example, has to be archived a second time.